The decision log at `docs/decisions.md` in the modelcontextprotocol/ext-skills GitHub repository tracks changes to the Skills extension of the Model Context Protocol (MCP). The Skills Over MCP Working Group maintains and evolves that extension. Related changes to the core MCP protocol take a different route: the group proposes them through the SEP process, the same process that produced numbered proposals such as SEP-2640.